**I want to simulate 5,000 developers against a Claude apps gateway, but I have one test login. Do I need thousands of accounts?**

One developer's token is enough. While `load_test_mode` is on (Claude Code v2.1.282 or later on the gateway server), each request may include an `x-load-test-user` header whose value is a whole number of up to seven digits:

```
x-load-test-user: 4217
```

The gateway counts every distinct number as its own developer, so sending values 1 through 5000 gives you 5,000 of them. Each simulated developer takes the email and groups of the developer whose token accompanied the request. Run this on a dedicated load-test deployment, because the mode answers every request with canned text and calls no model.